# Briefing: the Skills Cookbook for new contributors

**What it is.** The Skills Cookbook, in the `skills/` folder of Anthropic's `anthropics/claude-cookbooks` repository, is a Jupyter notebook cookbook showing how Claude's Skills feature produces Excel, PowerPoint and PDF documents. Skills are packages of instructions, executable code and resources that give Claude capabilities for specific tasks.

**Focus and audience.** Its Claude Code guide, `skills/CLAUDE.md`, names Finance & Analytics, with practical business applications, as the focus domain. The intended readers are intermediate developers and business analysts.

**Status recorded in the guide.** The first notebook was finished and tested, and its file downloads worked. Financial Applications, the second, was next in priority. Custom Skills Development, the third, was to come after the second.

**Configuration.** One variable is required in the `.env` file:

```bash
ANTHROPIC_API_KEY=your-api-key-here
```

A second is optional, meant for advanced examples and relevant if a proxy is in use:

```bash
ANTHROPIC_BASE_URL=https://api.anthropic.com  # If using proxy
```

**How long cells run.** The guide lists these observed generation times:

| Document | Observed time |
|---|---|
| Excel | ~2 minutes |
| PowerPoint (simple 2-3 slide presentations) | ~1-2 minutes |
| PDF | ~1-2 minutes |

According to the guide, well-scoped examples consistently finished in 1-2 minutes.